**Surely threshold compaction is out of beta on at least one of the Foundry options or Google-managed Google Cloud? And which API do I call for it?**

It is beta on all three: Claude Models on Google Cloud (Google managed), Microsoft Foundry (hosted on Anthropic) and Microsoft Foundry (hosted on Azure). On each of them, the Messages API is the only API listed as supporting threshold compaction, the feature that summarizes older context once input tokens hit a trigger. Managed Agents, where compaction is always on, is listed for other platforms, such as the Claude API and Claude Models on Google Cloud (Anthropic managed), but not for these three. On the Messages API you opt in yourself, with a `compact_20260112` edit in `context_management.edits` and the beta header `compact-2026-01-12`.